An admin screen for a podcast transcript archive shows only 20 stored files, although the team has uploaded hundreds through the Claude Files API. Nothing has been lost. The list endpoint is paginated, meaning that it returns results in pages, and each request returns up to `limit` files. The default `limit` is 20 and the maximum is 1,000. In the Python SDK the basic call is:

```python
client = anthropic.Anthropic()
files = client.files.list()
print(files)
```

Files are ordered newest first, so the 20 entries on the screen are the most recent ones. That order already suits a panel of latest transcripts. For a fuller view, the developer raises `limit`, up to 1,000 for each request, and fetches further pages once the archive holds more files than one page returns.